**Success doesn't mean the user arrived**

An MCP App in Claude has no assurance from a successful response that a new tab appeared or that the user landed on the linked page. Success here reports only that an attempt to open the link was made. This limit applies to a `ui/open-link` request that skipped the confirmation modal, which happens for a directory connector's allowlisted destination after a real user gesture.